**We swapped out a plugin Bundle mid-afternoon. Should sessions that were already open have dropped the plugins?**

*We detached it from our engineering Slack channel with the Claude Tag API, and I'd like to know what to expect from work in progress.*

Don't count on it. A Claude Tag Bundle packages access such as plugins, repositories and connectors, with optional instructions. When you delete its Bundle target (the attachment to a channel or workspace), Claude Tag tells the sessions running there that their access changed. Those running sessions might still keep the Bundle's plugins and instructions, so the notification isn't proof that both are gone.

Another attachment, such as one on the channel's workspace, would also preserve the access. The Claude Tag API is in beta and is available to Claude Enterprise organizations only.